**The runner's two outputs**

An eval for a Claude-powered application has three parts: input examples, a runner that executes the app on each input, and a grading method. In the workflow started by `/claude-api build-eval`, the runner writes files that the claude-api skill's report builder later reads. Two of them are expected in every variant directory, whether that directory is `baseline` or a later version.

The first is `results.jsonl`, which carries the per-case scores, performance metrics and tags. It supplies the numbers, and a variant that lacks it has no data in the report. The second is the set of files named `traces/<id>_rep<k>.json`, each holding the transcript of a case. These supply the evidence behind the numbers. With no traces, a reader cannot click through from a case to its conversation, and behaviour cannot be audited.

Visual material follows the same split. Consider an app that receives a screenshot of a web page and produces an image file. Both files are stored as sidecars and linked through the structured `attachments` slot so that the report can render them inline. The screenshot, being an input, is referenced on the `results.jsonl` row. The produced image, being an output, is referenced on the relevant trace turn.

While only a baseline exists, `results.jsonl` and `traces/` are all that the report requires. A second tier of files, namely `change.md`, `change.patch` and before/after snapshots, describes how a variant differs from the baseline. That tier becomes relevant when a `v1/` directory is added, either by hand or by `/claude-api hillclimb`.